**Keeping the catalog but refusing the admin area**

An antiques auction house hosts its public catalog and its back-office pages on one hostname. The developer would like Claude turned away from the back-office pages alone, and plans a refusal rule trimmed down to that portion.

In Claude Tag, the rule is a block domain entry in a Bundle, which refuses Claude's network requests to the hosts it names. Left at its defaults, it matches every port, method, and path of the host. Blocking only part of a host is less dependable, and it can break some tools.

The developer has to weigh that weakness against losing the catalog under a whole-host block. Neither form stops every way of reaching the host, such as opening a page with Claude's fetch tool. Block entries are created through the Claude Tag API, which is in beta for Claude Enterprise organizations only.